Timeouts, turn counts and output size are all fixed near the top of Anthropic's one-file Python orchestration mode example, which calls `claude-opus-5-6` through `client = anthropic.Anthropic()` and delegates to parallel subagents. Requests get 600 seconds (`REQUEST_TIMEOUT_SECONDS`), bash gets 60 (`BASH_TIMEOUT_SECONDS`), and tool results get 8000 characters (`TOOL_RESULT_MAX_CHARS`). In a normal run, the main loop allows 30 turns (`MAX_MAIN_TURNS`) and a subagent 15 (`MAX_SUBAGENT_TURNS`). The journal path is `orchestration_journal.json` unless `ORCH_JOURNAL` supplies another.